**Building custom video layouts in a Zoom app**

A developer who wants a Zoom app to arrange video in an immersive layout, or to place an overlay on a camera feed, should plan for two consequences: the app will run only on Zoom Client v5.10.6 or newer, and the Marketplace will list it under the category "Immersive App". Both follow from using the Zoom Apps SDK's Layers API (v1.5), as the zoom-apps-sdk skill's reference explains in the partner-built Zoom plugin of anthropics/knowledge-work-plugins.